**Gathering what a first self-hosted session needs**

Before any tool call can run on your hardware through Claude Managed Agents (beta) on the Claude API, an agent must already exist, and you need its ID. Your own machine carries the Claude API key plus an SDK or the `ant` CLI; the key never goes on the host that executes tools. That host runs macOS or Linux, provides Bash at the exact path `/bin/bash`, and has to make only outbound HTTPS connections. With these in place, a self-hosted sandbox can be served by the `ant` worker.